**Q: Just checking before I set up for "Picking the Right Model": the Python version requirement is only listed for the tau2-bench route, correct?**

Correct. Everyone doing this Code with Claude workshop needs Claude Code and an `ANTHROPIC_API_KEY`. The extra requirements, Python 3.12 or 3.13 and `git`, are listed for Option B, the path for people who have no eval handy and use Sierra's tau2-bench airline domain as a stand-in. Option A, where you bring your own eval and run the workshop's `eval-audit-and-sweep` skill on it, has nothing listed beyond Claude Code and the API key.